**Q: I'm new to Claude Code. Is there a special editor or setup screen for making my own subagent, or do I have to program one?**

You don't need either one. A Claude Code subagent (a specialized assistant that handles a specific type of task in its own context window) is a Markdown file with YAML frontmatter. You can get that file in two ways: describe the subagent to Claude in Claude Code, say where to save it, and let Claude write it, or write the file by hand.

Two things then shape the result. Where the file is stored decides who can use the subagent: `~/.claude/agents/` makes it available in all your projects, while `.claude/agents/` limits it to the current project. The frontmatter decides what the subagent is able to do.